A catering company has left a menu-costing app, and its traffic no longer goes out under the no-retention setup. What remains is the approval recorded on its profile, which a Python developer wants to clear and then verify.

That approval is the zero data retention (ZDR) eligibility mark on the end customer's Claude API user profile. In the Python SDK, the beta update method removes it when `efs_edc_20261119` is `None` and the beta is passed explicitly:

```python
client = anthropic.Anthropic()

profile = client.beta.user_profiles.update(
    "uprof_011CZkZCu8hGbp5mYRQgUmz9",  # the caterer's profile ID
    policy_attestations={"efs_edc_20261119": None},
    betas=["platform-efs-attestation-2026-11-05"],
)

print(profile.policy_attestations)
```

The printed value no longer shows the `efs_edc_20261119` key. The call belongs after the customer's requests have stopped being sent with ZDR, since it doesn't stop them, and it should be skipped if the caterer also has Enterprise Frontier Safeguards through the app.